**Plugin archive: definition for Plugins API uploads**

A plugin archive, in the Plugins API for Claude Enterprise organizations, is a ZIP file whose name ends in `.zip` or `.plugin`. It is one of two forms that an upload can take when creating a plugin (`POST /v1/organizations/plugins`) or creating a version (`POST /v1/organizations/plugins/{plugin_id}/versions`). The other form is a set of individual files. An archive upload consists of one archive, and the plugin's contents may be wrapped in a single top-level folder inside it.